Long chapters from a fan-fiction drafting tool on the Claude API keep landing in the eval's failed column. A look at the logs shows that the scoring script threw an exception on them, and the developer's catch-all handler wrote a zero.

Two things need fixing. First, the grader, the function that turns an output into a score, has to cope with the longest output a model might produce. It must not truncate the text, time out or crash, so the developer should try it on a very long chapter.

Second, when the grader does crash, the row is recorded as an error and not as a model failure:

```
status: error
```

A crash is the grader's fault. Logging it as a zero would charge the model for a defect in the scoring code.